Halfway through embedding a large catalog for a Claude-powered search tool, Oksana's Python script dies with an error about sending too many requests, and she restarts it by hand each time.

The Claude Cookbook's February 2024 notebook "Retrieval-augmented generation using Pinecone" guards against Voyage AI's `RateLimitError` with a retry loop. It noted that Voyage allowed 300 requests per minute at that time. Each batch's embed call sits inside a try/except block:

```python
from time import sleep

done = False
while not done:
    try:
        res = vo.embed(descriptions_batch, model="voyage-2", input_type="document")
        done = True
    except Exception:
        sleep(5)
```

`vo` is the Voyage client and `descriptions_batch` is the current list of texts. When the call fails, the loop sleeps 5 seconds and tries the same batch again until it succeeds. Oksana should note that the code catches every `Exception` and sets no limit on attempts.